Priya maintains a small tool that lets a desktop assistant look up bus timetables. It worked until she added a debugging line that prints each incoming query, and now the host can no longer talk to it. Her server is built on v2 of the MCP TypeScript SDK and started with `serveStdio(createServer)`, which serves a local MCP server by reading requests on stdin and writing responses on stdout. Standard output therefore carries the JSON-RPC messages of the protocol, and a single `console.log` corrupts that stream. Server code must never write to stdout itself. The fix is to send every log line to stderr with `console.error`:

```typescript
import { serveStdio } from "@modelcontextprotocol/server/stdio";

serveStdio(createServer);
console.error("example-mcp-server running on stdio");
```

Here `createServer` is her factory function, which returns an `McpServer` with its tools registered.